Because the relationships in a discounted cash flow (DCF) model are not linear, scaling one sensitivity cell to estimate another gives an inaccurate result. A formula like `=B88*(1+(0.096-0.116))` assumes linearity, and one like `=B88/(1+(E48-0.07))` divides by an adjustment factor. Neither reruns the valuation, since both are just simple arithmetic applied to cell B88. For this reason Anthropic's dcf-model skill, published in the anthropics/financial-services GitHub repository, marks both patterns as wrong and tells Claude not to use them in sensitivity tables.